Before rolling out a new Claude connection to store managers, a retail chain's analytics administrator wants to know which actions it offers for building and working with dashboards, and how she will recognize those actions by name.

The connection is Qlik MCP, offered through the Qlik listing in the Claude Marketplace, which links Claude to a Qlik Cloud tenant. Its tools carry a `qlik_` prefix, so they are easy to identify. Those for apps and dashboards include:

```
qlik_create_app
qlik_describe_app
qlik_cancel_app_reload
qlik_create_sheet
qlik_add_chart
qlik_add_filter
qlik_clear_selections
qlik_describe_exclusion
```

These match the listing's stated ability to explore apps, filter data and build dashboards from sheets, charts and KPIs. She can review the tool names at claude.com/marketplace/plugins/qlik before adding it to Claude.